A developer who wants Claude to search the web, fetch web content or run code in a sandbox can leave the execution to Anthropic. The application's role shrinks to turning the tool on in the Claude API request and reading what comes back; it does not generate the tool's output. Tools that work this way are called server-executed tools, in contrast to client tools, which the application runs itself.